**Starting each cost experiment with a cold cache**

Comparing the cost of two agent configurations on the Claude API is only fair if neither begins by reading a prompt cache that another run warmed. The first turn of each variant in the Claude Cookbook's cost optimization notebook, published August 9, 2026, showed 0 tokens read from cache. The notebook got that result by prepending a nonce to the system prompt, made of the variant's tag and the current time in nanoseconds:

```python
prefix = f"({tag} {time.time_ns()})\n\n"
system = prefix + SYSTEM_PROMPT
```